**Can a desktop agent be given a URL policy?**

No URL policy, file policy or state report can be set on a toolset that drives a desktop. Those settings exist on the browser toolset class, which accepts every constructor option in the Claude Python and TypeScript SDKs. A desktop agent uses the computer toolset class, and its list is shorter: `configs` for enabling members, `confirm` for approving or refusing each call, and `tool_configs` (`toolConfigs` in TypeScript) for fields such as `cache_control`. Both classes are in beta.